When a user explicitly asks for fresh content, or when the pages being fetched change rapidly, the web fetch tool can skip its cached content and retrieve the content anew. Those are the only two cases in which the cache should be bypassed. In the beta Messages API of Claude Platform, the switch is the optional boolean `use_cache`, set to `false` on a `web_fetch_20260318` or `web_fetch_20260309` tool definition.

```json
{"type": "web_fetch_20260318", "name": "web_fetch", "use_cache": false}
```